**How to attach files for Claude Tag**

Claude Tag, which is Claude working in a Slack workspace, accepts files attached to the message that hands it a task. These steps keep an attachment readable.

1. **Note the file type.** Claude reads images and PDFs directly. Any other type goes into Claude's working files, and Claude opens it from there when the task needs it.

2. **Check each file against its limit.**

| File type | Limit per file |
| :- | :- |
| Images | About 3.75 MB |
| PDFs | 5 MB |
| Other files (spreadsheets, code, archives, documents) | 100 MB |

3. **Count the attachments.** One message carries up to 5 files for Claude, and Claude ignores any beyond the fifth. Seven screenshots on a single message means that two of them go unread.

4. **Fix an oversized image or PDF before sending it.** Claude can't read an image or PDF that is over its limit. It still replies, but it answers from the rest of your message, so the reply won't reflect the file. You have three remedies: resize the image, split the PDF, or paste the text.

Suppose you want a summary of a 9 MB PDF report, a 2 MB screenshot and a 40 MB spreadsheet. The screenshot is under about 3.75 MB and the spreadsheet is under 100 MB, so both are accepted. The PDF exceeds 5 MB and has to be split into parts of up to 5 MB each. If it becomes two parts, the message holds four files, which is within the limit of five.